The `n` and `significant` fields belong to `PairedDelta`, the paired variant-versus-reference comparison in the hillclimb state schema (v2) used by the claude-api skill's eval reports.

```ts
n:           number,   // cases present in BOTH variants
significant: boolean,  // CI excludes zero
```

`n` is the number of eval cases that appear in both variants, so a case present in only one of them is not counted. `significant` is true when the confidence interval over the per-case deltas, bounded by `ci_lo` and `ci_hi`, excludes zero.